`pattern` is one of four items recorded for each finding in a preserved-thinking audit of a Claude API harness, an audit that looks for edits to earlier turns that invalidate replayed `thinking` blocks. It holds the cause in the API's words. The other three items are the site in the code, the traffic class and whether the edit is deliberate or accidental. A record is made for every pair-diff verdict (from comparing consecutive requests) and every confirmed code lead.